**Worked example: two MCP servers named `rooms` in Claude Code**

Marco added a room booking MCP (Model Context Protocol) server for himself with `claude mcp add --scope user`, under the name `rooms`. That entry is in `~/.claude.json` and applies to all his projects. Later, his team added its own `rooms` entry at project scope and committed `.mcp.json` to the room booking repository. Inside that repository, Marco now has two entries with one name.

Claude Code doesn't use both. When a name is saved at several scopes, it picks one entry, preferring local scope first, then project, then user. Marco has no local entry, so the choice is between the team's entry and his own.

**Before approval.** A repository's MCP server normally doesn't start in an interactive session until the user approves it, and Claude Code asks for that approval the first time someone starts an interactive session there. `claude mcp list`, the command that tries to connect to every server and reports its status, labels an unapproved project server `⏸ Pending approval`. For as long as Marco hasn't approved the team's entry, his interactive sessions use his user entry.

**After approval.** The project entry outranks the user entry, so Marco's interactive sessions in the repository use the team's `rooms`. He can type `/mcp` in the session, where ✔ marks a connected server and ✘ marks one that failed to connect. From the terminal, `claude mcp list` shows `✔ Connected` or `✘ Failed to connect`.

**With `claude -p`.** The approval step belongs to interactive sessions. Running `claude -p` with a single prompt skips it, and project MCP servers start immediately.